**Are the weights in an MCP Inspector load scenario just probabilities?**

*I want to compare before and after a code change, but if each call rolls the dice on which step to run, the two runs won't have the same mix. Do I need a seed?*

The mix is exact and involves no dice. With `--load-scenario`, which runs a weighted mix of tool, resource and prompt steps, the MCP Inspector picks steps by smooth weighted round-robin. Three steps with weights `7:2:1` start exactly 7, 2 and 1 calls in every 10, and those calls are interleaved. Because of that, two runs of the same scenario are comparable, so run the same file before and after your change.